Can a Java client for the Claude API take part of its configuration from the environment and its API key from code? Yes. Start a builder, add a step that loads system properties or environment variables, set the key explicitly, and build. In the Anthropic Java SDK the loading step is the builder method `.fromEnv()`, which shares its name with the static factory on `AnthropicOkHttpClient`.

```java
AnthropicClient client = AnthropicOkHttpClient.builder()
    // Configures using system properties or environment variables
    .fromEnv()
    .apiKey("my-anthropic-api-key")
    .build();
```